Lucia finished a long reserve review with Claude in Claude Cowork, opened her workbook and was about to type "fix the three cells we discussed" into the Excel sidebar.

That request would lack its background, because Claude for Excel starts its own conversation, separate from the one where the review ran. Before moving over, Lucia should ask Claude for a one-paragraph brief with the sheet references and formula flags. With the workbook open, she pastes the brief into the Claude for Excel sidebar:

```
Q1 reserve review — IBNR up $9.6M, ultimate up $6.4M.

Three formula fixes: Triangles!K47 (hard-coded LDF), Roll-forward!E22 (wrong column ref), BF Method!D38 (tail not flowing). Walk me through each, show me the corrected number, then re-run the reserve walk so I can see the clean ultimate.
```

The pasted text gives Claude for Excel the cells and problems it needs.